Opening Claude Desktop during an outage of the organization's bootstrap server (the endpoint that returns per-user configuration) doesn't hide existing work on version 3.6556.1 or later: projects, scheduled tasks, tasks, and Code sessions that are already on the device remain in their lists. The user still has to wait for the server to come back, except on a device that is able to use its own inference connection. The condition the app sits in while waiting is the degraded sign-in state.